Regulations.gov offers a JSON API covering rulemaking dockets, public comments and supporting documents. The endpoint listed in the regulatory-legal plugin's Regulatory Source Catalog, verified as of May 2026, is `https://api.regulations.gov/v4/documents`. Access requires a free key, which is obtained at open.gsa.gov/api/regulationsgov/. The catalog, written for the reg-feed-watcher skill in Anthropic's claude-for-legal repository, recommends this API for docket-level tracking and for pulling comments.